Because a nonexistent path and an unaccepted credential draw an identical 404 `not_found_error` with the message `Not found` from Anthropic's Compliance API, the response alone cannot identify the fault. Rule out the credential first, then the URL. A path deserves a check against the Compliance API reference when it is the only one failing, other paths work, and the credential is in order. For a key-based call, "in order" means a key beginning with `sk-ant-admin01-` or `sk-ant-api01-`, sent in the `x-api-key` header.